**Linux box, older Claude Desktop. I added a newer key to the managed settings file, next to `disableAutoUpdates`, and the app lost its settings. Expected?**

Yes. On Linux, a key in `/etc/claude-desktop/managed-settings.json` that the installed Claude Desktop version doesn't recognize turns off the settings from the in-app configuration window, the Enterprise Admin Console, or a bootstrap server, including the connection. That happens when the file holds no other key, or holds only app-behavior keys.

App-behavior keys are those, such as `disableAutoUpdates` or `egressProxyUrl`, that normally leave the rest of the device's configuration in place, so your file met the second condition. Add a new key to a device's file only after Claude Desktop on that device has updated to a version that recognizes it.